**There's no Enterprise Frontier Safeguards card on my Data retention page at all. Is that the same as being ineligible?** *Claude Platform on AWS.*

They are two different states, and each has its own next step. When the Claude Console hides the card completely, contact your Anthropic account team.

When the card is visible but marked **Ineligible**, look at the badge's tooltip, which says why and what to do. One known cause is an existing workspace on **Legacy ZDR** (Legacy Zero Data Retention). An organization with that arrangement uses Enterprise Frontier Safeguards by creating a new workspace and selecting the card during creation. Enterprise Frontier Safeguards is in beta.